# Decision guide: what to do with a Claude connector after its endpoint moves

A connector from the Claude Connectors Directory links Claude to a provider's MCP (Model Context Protocol) server at an endpoint URL. When the provider changes the URL behind its listing, anyone who added the connector earlier has three possible courses of action, each with a different result.

| Action | Result | Authentication |
|---|---|---|
| Leave the connector alone | It keeps working on the endpoint it was installed with | Unaffected |
| Remove it, then re-add it from the directory | The connection moves to the new endpoint | Claude prompts you to authenticate with the service again |
| Add it from the directory without removing the original | Two connections exist: the original and a new one on the updated endpoint | The original's authentication is unaffected |

**Do you only need the connector to keep running?** The listing change alone requires nothing from you. A connector installed before the change continues on its original endpoint, and you stay authenticated.

**Do you want to be on the provider's new endpoint?** Removal followed by re-adding from the directory is the way to move. Be ready to authenticate again.

**Does the directory say "not installed"?** The listing shows as not installed after an endpoint change even though your earlier connection still exists. Adding from that listing creates an extra connection next to the first. If one connection is what you want, remove the original before you add the new one.